**Does a benchmark cost finding carry over to your Claude workload?**

Not automatically. The observation that a higher Claude tier at lower effort costs less was recorded on tasks of ordinary size, billed at list prices, and it shifts from one benchmark to another. An app whose workload differs may see a different winner. The evidence that counts comes from scoring tier and effort combinations on the eval built for that app. That is the job of the staircase walk over model × effort, which treats the pattern as something to verify.